A travel-itinerary SaaS wraps every outbound call in the same retry loop. When an agency links its Claude organization and the token step fails, the loop resends the code whatever the failure was.

The code exchange in Linked billing (Claude Platform OAuth, beta) needs two separate branches.

If the exchange returns `invalid_grant`, the redirect URI or the PKCE code verifier was wrong, or the code had expired or been used already. Sending a wrong redirect URI or verifier consumes the code, so correcting the value and resending doesn't help. The customer must approve again, which starts with a new pushed authorization request.

If the exchange timed out, send that same code once more. Codes expire after 5 minutes, so the second attempt belongs right after the first.